**Mythos models and mid-loop reasoning: which version works where?**

Support for interleaved thinking, the reasoning Claude does between tool calls, depends on the platform. In the Messages API, the Mythos models with available status are:

| Platform | Mythos models listed |
| --- | --- |
| Claude API | Claude Mythos 5.2, Mythos 5.1, Mythos 5, Mythos Preview |
| Claude Models on Google Cloud (Anthropic managed) | Claude Mythos 5.2, Mythos 5.1, Mythos 5 |
| Amazon Bedrock (bedrock-runtime) | Claude Mythos 5.2, Mythos 5.1 |
| Amazon Bedrock | Claude Mythos 5.1, Mythos 5 |
| Claude Platform on AWS | None |

Claude Mythos 5.1 is the one version found on all four of these platforms that list any Mythos model. Claude Mythos Preview shows up only for the Claude API.